Claude Tag puts Claude in Slack, where any member can invite it to a public channel. An organization that wants Claude limited to approved channels makes two changes. It turns Claude on in each approved channel, then turns Claude off by default so that the other channels stay without it. The order matters, because turning the default off also removes Claude from channels that are in use. The per-channel part can be done through the Claude Tag API, a beta available only to Claude Enterprise organizations.